While writing a data-cleaning script, Wen asked Claude Code to send a helper off to comb through old log files, and she named the helper `logscan`. Ten minutes later she wanted to know whether it was still working, and she started scrolling up through the conversation for clues.

There is a quicker check. Her helper is a subagent, a delegated worker inside one Claude Code session that does a side task in its own context and returns a summary. For a named subagent running in the background of the current session, typing `@` followed by the first letter of its name shows its status. Wen types:

```text
@l
```

The shortcut applies to background subagents that have a name and belong to the session she is in. For background sessions, which are a different kind of worker, she would run `claude agents` to open agent view, a research preview.